To label incoming traffic, a developer at a music-lesson platform drafts three headers for Anthropic to send to her prompt-approval server: `X-Anthropic-Caller`, `webhook-source` and `caller_id`.

All three break the naming rules for **Custom request headers** in Inference hooks, the Claude Enterprise feature that sends prompts and tool calls to an AI security server for an allow or deny verdict. Names must consist of standard HTTP token characters and use `-` rather than `_`, which disqualifies `caller_id`. Names also can't collide with these reserved groups:

- request-framing headers such as `Content-*` and `Host`
- proxy and cookie headers
- client-address headers such as `X-Forwarded-*`
- the `webhook-*` signature headers
- the `X-Anthropic-*` prefix

Her first two names fall into the last two groups. A name like `Caller-Id` avoids these conflicts, provided that its value is printable ASCII.